**Can I control where in an HTTP request my vault secret gets inserted?**

*I'm new to Claude Managed Agents. My API key is stored as an environment variable credential. Does it get swapped in everywhere?*

You can choose the locations. In Claude Managed Agents (beta), a vault's `environment_variable` credential appears in the sandbox as an opaque placeholder, which is replaced with the real secret as a request leaves. The optional `injection_location` object decides which parts of that outbound request receive the secret. It sits inside `auth`, next to `networking`, and has two boolean fields: `header` for request headers and `body` for the request body. An `auth` value in the Python SDK looks like this:

```python
auth = {
    "type": "environment_variable",
    "secret_name": "NOTION_API_KEY",
    "secret_value": "ntn_your-secret-here",
    "networking": {"type": "limited", "allowed_hosts": ["api.notion.com"]},
    "injection_location": {"header": True, "body": False},
}
```